Before writing any code, the backend lead for a music festival app wants a readiness checklist. The festival's planning agent delegates stage schedules to helper agents, and she wants it to stay responsive while slow vendor lookups run.

The feature that fits is async tools in Claude Managed Agents (beta, header `managed-agents-2026-04-01`), which lets an agent keep working while its tool calls run. Her checklist has four items:

1. A configured agent whose model supports async tools.
2. A supported model on each predefined agent that the agent lists for subagents or workflows.
3. An agent environment.
4. The latest version of the SDK or the CLI.

The second item matters for her design. A supported model on the planning agent isn't enough, because every scheduling helper that it lists needs a supported model too.